**Q: I'm new to the Claude for Manufacturing plugin. If one of its skills finds something it wants to fix in my data but needs my okay first, where do I actually see that request?**

You see it in two places. The plugin's shared house style, kept in `shared/artifact-style.md`, defines a component called the proposal block for anything awaiting a yes. When a skill proposes a correction that it will not apply without approval, the proposal is visible on the artifact page (the HTML report the skill produces) as well as in chat. Someone reading only the page still finds the pending correction there, marked with a warning pill that reads "Awaiting approval".